Sommelier software for a restaurant treats whatever block comes right after a web lookup as that lookup's answer. It breaks one evening when Claude reads a vineyard's page and queries the cellar inventory together: the next block is the inventory call, not the page.

Position is the wrong key on the Claude API. A `server_tool_use` block, which records a call to a tool that Anthropic runs, is linked to its result block through `tool_use_id`. In a turn that mixes a server tool with a client tool (one the app's code runs), the two land in separate responses, and the second response does not repeat the `server_tool_use` block. The fix is to remember each call's `id`, such as `srvtoolu_01HxbWnMRmbWyMfUtJKC45rA`, and match it when a `web_fetch_tool_result` with that `tool_use_id` appears in the later response.